Every Monday, Claude used to prepare a status summary for Hakim, a facilities manager. On the first Monday after he moved to a new computer, nothing ran.

The export zip file from Claude Desktop for Claude for Government does include your scheduled tasks, skills you saved, and plugins you uploaded, but they arrive turned off. Hakim turns on the ones he wants on the new computer.

Each kind also imports only if the organization allows it. The switches are **Let members create skills**, **Scheduled tasks**, and **Let members add their own plugins**, and they must be on in addition to **Export and import between computers**. If Hakim sees "Not allowed by your organization," he asks his administrator to allow that kind of data, restarts Claude Desktop, imports the same zip file again, and clicks **Import as my own**.